**Q: Minimum body for `POST /v1/organizations/federation_rules`?**

A Create Federation Rule request in the Claude API needs `issuer_id`, `match`, `name`, `oauth_scope` and `target`. It also needs `workspace_id` unless `applies_to_all_workspaces` is true.

```json
{
  "issuer_id": "fdis_01SDCCSbTxrXDpWc1phhtcfK",
  "match": {"subject_prefix": "repo:my-org/my-repo:ref:refs/heads/main"},
  "name": "prod-deploy-pipeline",
  "oauth_scope": "workspace:developer",
  "target": {
    "type": "service_account",
    "service_account_id": "svac_01SDCCSbTxrXDpWc1phhtcfK"
  },
  "workspace_id": "wrkspc_01AbCdEfGhJkLmNpQrStUvWx"
}
```

The optional fields are `applies_to_all_workspaces`, `attributes`, `description` (free text of up to 2000 characters) and `token_lifetime_seconds`. Leave `attributes` empty, because it is not yet supported and any non-empty value is rejected with 400. The request must be authenticated with an OAuth access token that has the `org:admin` scope.